# Default redaction on `plugin_loaded`, `plugin_installed`, and `skill_activated`

`plugin_loaded`, `plugin_installed`, and `skill_activated` are Claude Code OpenTelemetry events that hide names differently for plugins that are neither built in nor from official-tier marketplaces. By default, `plugin_loaded` fills `plugin.name` and `marketplace.name` with the literal string `third-party`. The other two events drop both attributes entirely. On `skill_activated`, `skill.name` is additionally replaced with `custom_skill`. Setting `OTEL_LOG_TOOL_DETAILS=1` switches all three events to real names.